**Artifacts and connector tool settings**

Artifacts in Claude Desktop on Claude for Government are bound by the same tool settings that apply when Claude calls a connector directly. If an administrator has switched a connector tool off, an artifact's call to it is refused. If a tool requires approval on every use, it will not run from an artifact unless the user approves that specific call.